`id` is a read-only String on each object in the `items` list returned by the `anthropic_beta_memory_stores` data source of the Anthropic Terraform provider. It holds the memory store's unique ID, which has the form `memstore_...`. This is the value you use to attach the store to a session.

```hcl
data "anthropic_beta_memory_stores" "all" {}

output "store_ids" {
  value = data.anthropic_beta_memory_stores.all.items[*].id
}
```